**We're in a hurry and I'd love to just lift the manifest out of one of Zoom's public samples for our Contact Center embed. Any reason not to?**

There is one. The samples validation summary in the contact-center skill of the partner-built Zoom plugin for Claude warns that some public sample manifests contain values that conflict with the expected Contact Center embedding configuration. The plugin says those manifests should be reviewed per environment, so check the values against each environment you run in before relying on them. The warning covers some manifests, not all of them, and it appears among the contradictions and drift signals that the plugin recorded while checking Zoom Contact Center samples.